The `seo-pop` skill is part of the Seo Pop plugin in the Claude marketplace. Its description says to use it "when the user asks about a website's SEO or AI search presence". Examples of such requests include site audits, keywords, backlinks, competitors, Google rankings, content briefs, and brand mentions in ChatGPT, Gemini and Perplexity.